Three kinds of work bring interleaved thinking, the reasoning Claude does between tool calls, to a Claude Platform developer's attention:

- building an agent whose next step depends on what a tool returns
- seeing reasoning appear partway through a loop of tool calls
- setting output limits or estimating cost for a task with many tool calls

Any one of them is enough to make the feature relevant.